Following an older video tutorial, Andre tries to set up a specialist helper for database migrations. The tutorial walks through a step-by-step menu that his copy of Claude Code does not show.

The menu was the `/agents` wizard, and Claude Code 2.1.198 (July 1, 2026) removed it. The helper Andre wants is a subagent, an agent that Claude launches for delegated tasks. That release named two ways to create or manage subagents in place of the wizard.

The first is to ask Claude in plain language:

```
Create a subagent that reviews database migrations.
```

The second is to edit the `.claude/agents/` directory directly. Andre can use either route both for making the new subagent and for changing it later, and he can ignore the wizard steps in any tutorial recorded before 2.1.198.